Reusing one value across several authorization attempts breaks a Claude Platform OAuth (beta) rule for `state`, which must be random and single-use. It can run to 2,048 characters, the same ceiling that applies to `redirect_uri`, an exact match of a URI registered on the app. The PKCE `code_verifier` has a narrower range of 43 to 128 characters. What the pushed authorization request (PAR) carries is `BASE64URL(SHA256(code_verifier))` with the padding left off, under the name `code_challenge`.